Being an approved partner in a limited access program is the condition for using some of the Claude models that Anthropic designates as Covered Models, a category for models whose capabilities warrant additional safeguards. These models are not generally available, unlike Claude Fable 5, Claude Fable 5.1, and Claude Fable 5.2. The limited-availability models are Claude Mythos 5, Claude Mythos 5.1, and Claude Mythos 5.2.